**A colleague says adding `instructions` to compaction is a harmless wording tweak. Any side effect on Claude Haiku 5.5 I should know about before I ship it?**

There is one, and it depends on the kind of compaction. The `instructions` parameter of the Claude API's server-side compaction takes your own summarization prompt. On models with preserved thinking (those whose `thinking` blocks are verified against the conversation that produced them, Claude Haiku 5.5 among them), threshold compaction with custom `instructions` writes its summary without the earlier thinking. So the tweak affects what the summarizer has available as well as what it's asked to do.

On-demand compaction (beta `compact-2026-09-04`; confirm model and platform availability) behaves differently: its summarizer always reads the earlier thinking.